`web_search` and `web_fetch` are the two web tools available to Claude Managed Agents. With `web_search`, an agent looks things up on the web, and with `web_fetch`, it reads the contents of a page. Both operate through the inference provider, the service that runs the model for the server. A self-hosted Claude Managed Agents server starts with `web_search` and `web_fetch` switched off, so agents on it can't use either tool until someone turns them on.